A biostatistician knows that one pivotal paper is missing from the folder he supplied. He wants to be sure that a remembered number will not appear in the forecast dressed up as a cited one.

Clinical Trial Forecast, Anthropic's skill for estimating whether a registered trial will meet its goal, addresses this directly. It tells its sub-agents, the separate agents that perform each step, never to fill a gap from memory as if it came from a source.

The instruction gives two places to report the problem. The sub-agent says what is missing in the gaps field. When a specific paper would settle the question, it also lists that paper in paper_requests. For the biostatistician's absent paper, the skill calls for an entry in those fields and not a recalled figure.